Between her agency job and the running club she volunteers for, Aisha keeps two Google accounts signed in to the same browser. When she asks Claude to fix formulas in the club's membership spreadsheet, every action fails and it can't read the sheet.

Claude for Google Workspace, the beta sidebar for Google Docs, Sheets, and Slides on Pro, Max, Ultra, Team, and Enterprise plans, usually fails this way when the browser is signed in to more than one Google account. The fix is to open the file in a browser window that is signed in to only one Google account. A separate Chrome profile is one way to get such a window. Once the spreadsheet is open there, Aisha reopens Claude from the Extensions menu and repeats her request.